To compare models fairly, a developer building a real estate listings checker wants the widest possible selection on one platform. The agent opens agents' websites and verifies that advertised homes are still for sale.

The beta browser and computer use SDK toolsets, which let Python or TypeScript code connect Claude to a browser or desktop, have their longest list on four platforms. The Claude API, Claude Models on Google Cloud (Anthropic managed), Claude Models on Google Cloud (Google managed) and Microsoft Foundry (hosted on Anthropic) share the same 14 models through the Messages API:

- Claude Fable 5.2, 5.1 and 5
- Claude Mythos 5.2, 5.1 and 5
- Claude Opus 5.6, 5.5, 5 and 4.8
- Claude Sonnet 5.6, 5.5 and 5
- Claude Haiku 5.5

Running the comparison on any of these four covers every listed model. Amazon Bedrock, Claude Platform on AWS and Foundry hosted on Azure list fewer.